**Q: My understanding is that the SARIF and JSONL from the Claude Security plugin come out of a script, and the agent doesn't write them itself. Correct?**

Yes, that is how it works. In the Claude Security plugin for Claude Code, `render_report.py` generates the machine-readable companions to the report from two inputs, `findings.json` and `votes.json`. Those companions are the JSONL, the SARIF and the stamp. The plugin's report spec tells the Security Lead, the agent that writes the markdown report `CLAUDE-SECURITY-RESULTS.md`, not to hand-write any of the three. It adds a second instruction: the JSONL is not to be restated in the markdown report, because that file is the part a person reads.